**I found the method I need in the C++ side of Zoom's Unreal wrapper. Our designer works in Blueprint, so I can just assume she has the same call, can't I?**

Don't assume it; confirm it. The Unreal Engine wrapper for the Zoom Meeting SDK is exposed through both C++ and Blueprint, and the Meeting SDK Unreal Guide in the partner-built Zoom plugin (Anthropic's knowledge-work-plugins repository) makes comparing the two an explicit step. Its wording is: "Confirm C++ wrapper method availability vs Blueprint wrapper availability." In practice, look up the method in the Blueprint wrapper as well as the C++ wrapper before your designer plans work around it.